**Q: Query string options when submitting a statement to Snowflake's SQL API?**

The snowflake-api skill's reference in Anthropic's claude-tag-plugins repository lists four query parameters for `POST /api/v2/statements` in the Snowflake SQL API v2:

- `requestId` is a UUID you supply so that the submission is idempotent.
- `retry` set to `true` deduplicates the request against an earlier one with the same `requestId`.
- `async` set to `true` makes the call return `202` immediately instead of waiting.
- `nullable` controls how SQL NULLs appear. It defaults to `true`, which gives JSON `null`; with `false` you get the string `"null"`.

For example, `POST /api/v2/statements?async=true&nullable=false` returns at once, and NULLs come back as strings.